**Worked Example: Shipping and Reverting a Plugin Version**

Anthropic illustrates the Claude Enterprise Plugins API with a release pipeline. In its example, the pipeline uploads a new version of a plugin and, if something breaks, switches members back to the version they had before. The steps below map that scenario onto the API's operations and onto the permissions of an Enterprise Admin API key, where `read:plugins` allows viewing plugins and `write:plugins` allows publishing, setting versions, or changing access.

**Looking at what exists.** The API can list the plugins in the organization. Viewing plugins calls for `read:plugins`.

**Uploading the release.** The pipeline publishes a new version of the plugin. The API can publish entirely new plugins as well as new versions, and publishing requires `write:plugins`.

**Deciding what members receive.** Admins can choose which version members get. Setting versions is also covered by `write:plugins`.

**Recovering from a break.** If the new version causes a problem, the pipeline uses that same version control to return members to the version they previously had. Because this step sets a version, `write:plugins` is again the permission involved.

One more operation sits outside this particular example. The Plugins API also sets who can use each plugin, and changing access falls under `write:plugins` as well. The API is available to eligible Claude Enterprise organizations.